**Can't I just hardcode `drop_block` in my shared client and never see these thinking 400s again?**

Don't. On the Claude API, `"drop_block"` is a recovery step for a conversation that has already hit a prefix check 400, meaning content before a thinking block changed. Dropping thinking has a cost, so it shouldn't go on all conversations to hide errors. Send it on the affected conversation's later requests; it acts only on the request that carries it. In the Python SDK (beta):

```python
response = client.beta.messages.create(
    model="claude-opus-5-6",
    max_tokens=16000,
    thinking={
        "type": "adaptive",
        "block_binding": {"prefix_mismatch_behavior": "drop_block"},
    },
    messages=messages,  # the affected conversation's history
    betas=["thinking-binding-controls-2026-08-01"],
)
```

The API drops the invalid blocks and the request succeeds. Sending the setting with thinking off is itself a 400 error.